**Q: I build an IDE extension that talks to MCP servers. What would Server Cards let me, or anyone else, do?**

Your case is the first of three that SEP-2127 lists. That Model Context Protocol proposal, created on 2026-01-21, describes Server Cards as metadata documents that clients can read without connecting to a server.

- **Autoconfiguration:** An IDE extension configures itself when pointed at a domain, which eliminates manual setup.
- **Automated discovery:** Clients and registries crawl domains to find available MCP servers, which enables ecosystem-wide server indexes.
- **Reduced latency:** A client displays server information and metadata without opening each advertised endpoint.

For your extension, a user would supply a domain instead of entering a transport URL for every server.